**Q: I run webinars for users in our Zoom sub accounts and need to handle sign-ups and panelists by API. What covers that?**

The classic OAuth scope `webinar:master` ("View and manage sub account's user webinars") does, according to the scopes reference in the Zoom plugin for Claude in anthropics/knowledge-work-plugins.

For sign-ups, which Zoom calls registrants, its list has Add a webinar registrant, Get a webinar registrant, List webinar registrants, Delete a webinar registrant, Update registrant's status and Perform batch registration. It also includes List registration questions, Update registration questions and Get webinar absentees.

On the panelist side there are four APIs: Add panelists, List panelists, Remove a panelist and Remove all panelists.